The prefix tells the two IDs apart in the Claude API's example Workspace membership response. The value `wrkspc_01AbCdEfGhJkLmNpQrStUvWx` starts with `wrkspc_` and identifies the Workspace, while `user_01WxYzAbCdEfGhJkMnPqRsTu` starts with `user_` and identifies the user. These sample values fill the `workspace_id` and `user_id` fields in the example 200 response of the Get Workspace Member endpoint.